The Neon connector for Claude lists several tools named for projects, branches and organizations. For projects there are `create_project`, `delete_project`, `describe_project` and `list_projects`. For branches there are `create_branch`, `delete_branch`, `describe_branch` and `list_branch_computes`. The set also includes `list_organizations` and `get_connection_string`. All ten appear in the tool list on the connector's page in the Claude marketplace on claude.com.